An in-house lawyer is compiling a list of the open-source tools her company's engineers use, along with the terms that cover each one. One entry is the Anthropic Terraform provider, hosted on GitHub as anthropics/terraform-provider-anthropic. She needs to know whether a single set of terms applies to every file in it.

The project is licensed under the Apache License, Version 2.0, whose text is in the repository's `LICENSE` file. There is one exception: a file whose header names another license falls under that other license instead. She does not have to open every file to find these cases, because the repository's `NOTICE` file lists them. Her entry therefore records Apache 2.0 as the project license and refers to `NOTICE` for the files that carry a different one.